The English language arts reference of Anthropic's `k12-lesson-differentiation` skill explains how to use prerequisite standards. The instruction applies when the Learning Commons Knowledge Graph, a Claude connector giving access to academic standards and their progressions, names a prerequisite standard. Claude is then told to identify which reading or writing skill students already have from that standard, and to build the below-level scaffold as a bridge from that prior skill to the grade-level task.